A freelance mobile developer has heard that her coding tool can look at a project and propose changes before she starts her day. She is choosing which conference talks to attend and wants one that ends with something she can try herself, starting with knowing what to type.

Claude Code calls these proactive setups routines, and the command for creating one is:

```
/schedule
```

Anthropic's Code with Claude session on proactive agent workflows matches her goal. Its abstract promises that attendees will see one routine built end to end, will learn the trigger, context, and steering decisions behind any routine, and will leave "one /schedule command away" from their first. After watching the demonstration, her remaining step is to run `/schedule` in Claude Code to set up her own routine.